**Decision guide: do MCP tunnels fit this deployment?**

MCP tunnels are an Anthropic feature for connecting Claude to MCP servers on a private network. Four questions help a team decide whether to pursue them, based on Anthropic's May 19, 2026 announcement.

**Do agents need to reach internal systems?**
This is the case that the feature addresses. Anthropic says that with tunnels "agents can reach internal systems while those services stay within your enterprise boundary." A team whose agents need systems inside its own network matches that description.

**Should the services stay off the public internet?**
A tunnel makes the connection to the private MCP server without exposing services publicly and without opening inbound ports, which are ports that accept traffic from outside the network. A team that wants Claude to use an internal MCP server while leaving those ports closed is describing what tunnels do.

**Who will look after the tunnels?**
Organization admins manage them, and they do so in the Claude Console, where MCP tunnels is listed under Manage. A team should identify its admin before planning the work.

**Is a preview-stage feature acceptable, and has access been requested?**
Anthropic released MCP tunnels as a research preview, marked Beta, for the API account type. An organization needs to request access to use it, so that request belongs at the start of any plan that depends on tunnels.